**Locking `credentials.preset` in Claude Code sandbox settings**

`credentials.preset`, a key in the `sandbox` object of Claude Code's Bash sandboxing settings, is locked against developer changes when managed settings set it to `"standard"`. This needs Claude Code v2.1.341 or later.

```json
{
  "sandbox": {
    "credentials": { "preset": "standard" }
  }
}
```

The lock has two limits. Developers can still open a location that is hidden by default, for example with a `filesystem.allowRead` entry. Some Claude Desktop sessions also ignore the key, so add managed `deny` entries for the locations you want hidden there.